`ANTHROPIC_API_KEY` is the environment variable through which a Kotlin client for the Model Context Protocol (MCP) receives its Anthropic API key. It should be set in the environment rather than hardcoded. API keys and other secrets can be stored in `local.properties`, in environment variables or in a secret manager. For local development, `.env` files are suitable when paired with appropriate `.gitignore` rules. The tutorial client reads the key like this:

```kotlin
val apiKey = System.getenv("ANTHROPIC_API_KEY")
```